**Q: `/performance-review` in the HR plugin: what modes, and what if I don't pick one?**

A: The command, part of the human-resources plugin in Anthropic's anthropics/knowledge-work-plugins repository, has three modes:

```
/performance-review self-assessment       # Generate self-assessment template
/performance-review manager [employee]    # Manager review template for a specific person
/performance-review calibration           # Calibration prep document
```

The `self-assessment` mode generates a template for reviewing your own work. The `manager` mode takes an employee and produces a manager review template for that specific person. The `calibration` mode produces a calibration prep document. When no mode is specified, the skill's instructions tell Claude to ask what type of review you need.